**The per-session cap on memory stores**

The per-session memory store limit in Claude Managed Agents is 8. A memory store, currently in beta, is a collection of text documents that persists beyond a single session, and each one is listed in the session's `resources` array at creation. Using more than one makes sense when parts of an agent's memory belong to different owners or follow different access rules, for example a `read_only` standards store next to a `read_write` store for a project.